# `/loop` in Claude Code remote sessions

`/loop` is a Claude Code command that stopped being promoted in remote sessions as of version 2.1.172 (June 10, 2026). The reason was a limitation of those sessions: a pending loop does not keep the remote session's container alive. The change reported in that release concerned whether Claude Code promoted the command in remote sessions.